**Defending on the plaintiff's own misconduct**

Wrongful or inequitable conduct by a plaintiff does not complete this equitable defense alone. Under the baseline, the conduct must also relate directly to the subject of the claim, and the defendant must have been prejudiced. Those three elements form the unclean hands template that the claim-chart skill uses in Anthropic's claude-for-legal repository, where templates are baselines and carry no authority over a pattern instruction or statute.